**I've got Claude Code running in a terminal at my desk with an MCP server that provides skills. Can I trigger one from my phone?**

Yes. Connect to that interactive terminal session over Remote Control from your phone or a browser, then ask Claude to use the skill. In Claude Code v2.1.332 or later, you can also send the skill's command directly. For a server named `docs` with a `pdf` skill, this runs it on `report.pdf`:

```text
/docs:pdf report.pdf
```

Be aware that a skill command sent over Remote Control can load without approval. On versions before v2.1.332, ask Claude to use the skill instead of sending the command.